An event-ticketing agent on Claude Sonnet 5.6 fetches a venue's seat map, receives a result showing a closed balcony, and immediately tries to book balcony seats anyway. The developer wants it to slow down and absorb what each lookup returned.

Claude can already reason between tool calls. That ability is interleaved thinking, on by default in the Messages API as part of adaptive thinking. Claude often skips it when the next call seems obvious, though, and two levers bring more of it. One is to raise effort. The other is a short instruction in the system prompt:

```text
After each tool result, reflect on what it shows and plan your next step before you act.
```

More reflection has a price, since each round of thinking is billed as output and then as input for the rest of the turn.